**Worked Example: A Zoom Token That Works on One Endpoint Only**

Suppose a developer reports that a Zoom access token succeeds on one REST API endpoint and fails on another with an error reading "does not contain scopes". The Token + Scope Playbook in the partner-built Zoom plugin, part of Anthropic's knowledge-work-plugins repository, offers a route through the case.

The first question is what kind of OAuth app issued the token. According to the playbook, the wrong app type is the number one cause of "token works for endpoint A but not endpoint B". There are two candidates. Server-to-Server OAuth serves backend automation and shows no user consent screen. User OAuth (authorization_code / PKCE) serves per-user actions and involves user consent.

Assume that the app type is right for the job. Since the error names missing scopes, the developer enables them for the app in Marketplace, then repeats the call with the old token and sees it fail again. The playbook accounts for this result: tokens don't gain scopes retroactively, so the fix is complete only once a new token has been obtained.

If the failure continues with what the developer believes is the new token, its origin deserves a check. The playbook warns that mixups happen when tokens are created from multiple environments (dev/stage/prod) or accounts. It lists three things to request from the developer: the app type, the human-readable account id and the exact endpoint being called.